Tomás, a support operations lead, reads the directions that Claude Tag has been given in his team's Slack workspace and finds text that several people seem to have written. He wants to know which levels added to it, and in what order.

Instructions for Claude add up: the text of every settings level that sets them is joined, broadest first. That is why `items.sources.instructions`, in the `anthropic_beta_claude_tag_slack_workspaces` data source of the Anthropic Terraform provider (public beta), is an Attributes List, while the other members of `sources` are single Attributes. It lists every settings level that contributes text to `instructions`, broadest first, in the order their text is joined. When no level contributes any text, the list is empty.

```hcl
data "anthropic_beta_claude_tag_slack_workspaces" "all" {
  include_inherited = true
}

output "instruction_levels" {
  value = [for w in data.anthropic_beta_claude_tag_slack_workspaces.all.items : w.sources.instructions]
}
```